**Questions and answers for Claude Dashboards users moving to Claude Data**

*What happened to Claude Dashboards?*
Anthropic's Claude changelog announced that it had reached general availability under a new name, Claude Data. The reason given was that the product now covers more than dashboards.

*What can Claude produce besides a dashboard?*
Claude can help draft data stories or narrated videos based on a user's metrics. The user is expected to review these drafts before sharing them.

*Can a dashboard match an organization's visual style?*
Yes. Dashboards in Claude Data can follow the organization's design system.

*What controls loading and refreshing?*
Caching makes dashboards load faster. Refreshing is configured dashboard by dashboard, since a user can set a refresh cadence for each one.

*How can an edit be traced or undone?*
Tracked changes record who edited what. That record makes it possible to return to an earlier version.

*Does someone have to switch Claude Data on?*
The default differs by plan. According to the general availability announcement, Team plans had Claude Data on by default, while Enterprise plans were scheduled to have it turn on by default on November 20.

*Who can override the default, and where?*
Admins can. The control is in Organization settings > Artifacts, and they can change it at any time.